When several subagents show up in Claude Code's task list and transcript, giving each its own display color helps tell them apart. The available choices are `red`, `blue`, `green`, `yellow`, `purple`, `orange`, `pink` and `cyan`. Assign one through the `color` field in the YAML frontmatter of the subagent's file, for instance `color: purple`. A definition is valid without it.